Reading material and a workspace are separate needs for someone routing support tickets with Claude. For more example code and detailed guidance on evals (evaluations of the classifier's results), go to https://platform.claude.com/cookbook/capabilities-classification-guide, which is the classification recipe. To build the routing workflow and evaluate it, go to https://platform.claude.com/dashboard, which is the Claude Console.